The prefix hash that Claude prompt caching writes at a `cache_control` breakpoint includes the marked block's own text, timestamp and all. In this Messages API `system` value, the time changes per request:

```json
"system": [
  { "type": "text", "text": "Long static instructions..." },
  {
    "type": "text",
    "text": "Current time: 14:03:22",
    "cache_control": { "type": "ephemeral" }
  }
]
```

Each request therefore yields a different hash. The backward search (lookback) then checks the static block, but no breakpoint was ever set there, so no entry exists. Every call pays for a fresh cache write, and none receives a cache read.